**`max_content_tokens` and `user_location` in multiagent sessions**

`max_content_tokens` caps how much page content `web_fetch` places in the context, and `user_location` localizes `web_search` results. Neither setting is combined across agents in a Claude Managed Agents (beta) multiagent session. Each thread picks a single value in this order:

1. The value in the thread's own tool configuration, if it is set.
2. The value from the agent that called it.
3. The current configuration of the session's agent.